To survive election-night traffic, a local news site once routed overflow headline rewrites to Claude Opus, reasoning that the smaller models would hit their request ceilings first. The new maintainer asks whether the detour still has a purpose.

Its premise ended on June 26, 2026, when rate limits, the caps on how much an organization can send, were raised across the Claude API. After that change, Claude Sonnet and Claude Haiku rate limits matched those of Claude Opus at every usage tier. Developers did not have to do anything to receive the increase.

Claude Opus no longer had higher limits than the other two families at the site's tier, so the maintainer can reconsider the overflow rule and pick the headline model on other grounds. The organization's current numbers are shown in the Claude Console at platform.claude.com/settings/limits.